Before approving anything, an engineering manager named Dana wants proof that the assistant respected the incidents she excluded and did not quietly settle disagreements about who owns what.

The `oncall-setup` skill in Anthropic's oncall-kit repository builds that proof into the Phase 1 (Mine) gate, where Claude stops for review after drafting playbooks from incident history. The gate post must open with a verifiable header of mechanical self-checks, not prose. It includes:

- The count of mined incident IDs, which must equal the entry count in `lessons.md` and contain zero holdout or excluded IDs. All three checks and their results are stated.
- A line reading exactly "Routing conflicts: none" or "Routing conflicts: [list]". Resolving a conflict silently is forbidden, and this line makes silence impossible.
- One sample correlation row showing its provenance tag, such as `(seen 1×, unverified)`.